# Compatibility sheet: thinking blocks for Claude Opus 5.5 and Claude Sonnet 5.5

Reading another model's `thinking` blocks is a one-directional relation, so each model has an inbound list and an outbound list. The lists hold on every platform that offers both models in a pair. Each model also reads its own blocks.

| | Claude Opus 5.5 | Claude Sonnet 5.5 |
|---|---|---|
| **Reads blocks from** | Claude Opus 5; earlier Opus, Sonnet and Haiku models; Claude Sonnet 5.5; Claude Haiku 5.5 | Claude Sonnet 5; Claude Opus 4.8; Claude Haiku 4.5; earlier models; Claude Haiku 5.5 |
| **Does not read** | any Claude Fable or Claude Mythos model | Claude Opus 5; Claude Opus 5.5; any Claude Fable or Claude Mythos model |
| **Its blocks are read by** | Claude Fable 5.1, Claude Mythos 5.1, Claude Fable 5.2, Claude Mythos 5.2, Claude Opus 5.6, Claude Sonnet 5.6 | Claude Opus 5.5, Claude Fable 5.2, Claude Mythos 5.2, Claude Opus 5.6, Claude Sonnet 5.6 |

The bottom row is complete: no other model reads those blocks.

When the destination reads the blocks, the reasoning carries over and `input_transformations` is `[]`. That result was observed on the Claude API on 2026-10-14 for Claude Sonnet 5.5 to Claude Opus 5.5, and on 2026-11-25 for Claude Opus 5.5 to Claude Fable 5.2. When the destination does not read them, they are dropped with reason `model_binding_mismatch`, and the status is 200 under both `prefix_mismatch_behavior` values, `"error"` and `"drop_block"`.

Three asymmetries stand out. Claude Opus 5.5 reads Claude Sonnet 5.5, but the reverse move drops the blocks. Claude Fable 5.1 reads Claude Opus 5.5, while Claude Fable 5.1 to Claude Opus 5.5 is a downgrade. A server-side fallback from Claude Sonnet 5.5 to Claude Sonnet 5 loses the reasoning that the opposite move keeps.